A sales operations manager at a software company uses Claude during the day and wants to know whether there is a plugin aimed at the AI agents behind her team's go-to-market work. She would like to know where to find it and how to add it.

Spara is listed in the plugins section of the Claude Marketplace, at claude.com/marketplace/plugins/spara. Its tagline is "Build the agents that run your GTM," where GTM stands for go-to-market. That tagline matches her interest, since Spara describes itself as the platform for agent-led growth. To get it, she opens the Spara listing and chooses the "Add to Claude" option, which opens in a new tab.